**Q: Go SDK. `SafeguardsStorage` is set to the customer's bucket. Should `TranscriptsStorage` point at ours?**

Point it at the customer's bucket too. When you create a customer-linked Enterprise Frontier Safeguards (EFS) workspace through the Claude Platform Admin API, the one customer bucket that you registered goes in both fields.

The Admin API names are `safeguards_storage` and `transcripts_storage`. Go and C# use `SafeguardsStorage` and `TranscriptsStorage`, while Java and PHP use `safeguardsStorage` and `transcriptsStorage`. This holds whether the bucket is on Amazon S3 or Google Cloud Storage. Make the call with a credential that can attach storage. During the beta, consult your Anthropic account team first, because the attach can affect whether Transcripts and Safety Cases arrive in your organization's buckets, including your own.